**Our team only cares about Safety Cases. Will Transcripts land in our bucket too?**

*We use Enterprise Frontier Safeguards with customer-owned storage and would rather not collect extra files.*

Yes, they will. In Enterprise Frontier Safeguards (EFS, currently in beta), customer-owned storage handles a workspace's Transcripts and Safety Cases as a pair. Both go to the same bucket in your cloud account, and you can't opt into one while declining the other.

Turning this on takes two steps. First confirm that the bucket can receive these files; on Claude Platform, the names of its roles tell you. Then select the bucket for the workspace under **Safety Case and Transcript storage**. Claude Platform on AWS and Claude Models on Google Cloud (Anthropic managed) each have their own EFS setup steps for that setting.